A developer building a desktop automation for a furniture retailer is drawing the architecture diagram. One box is blank: where do the screen captures and exported files end up after Claude finishes a session, and who keeps them?

With the computer use tool, which gives Claude screenshot, mouse and keyboard control, they stay with the developer. The tool is client-side, so screenshots and files are captured and stored in the application's own environment, not by Anthropic. Anthropic processes the screenshot images and action requests in real time as part of the API call.

Since the application decides where and how this data is stored, the computer use tool is eligible for zero data retention (ZDR), with restrictions that apply to Covered Models. The storage box on the diagram therefore belongs inside the retailer's environment.